**Reading the enabled flag and permission policy of three agent tools in Terraform**

To see whether an agent's `read`, `grep` or `glob` tool is enabled and which permission policy governs its execution, a Terraform configuration looks at two values per tool, and neither can be set because both are read-only. They are the Boolean `enabled` and the Attributes block `permission_policy`, and the pair is identical for each of the three tools. The Anthropic Terraform provider, installed as `anthropics/anthropic`, returns them through its `anthropic_beta_agents` data source under `items.tools.agent_toolset_20260401.configs`.

```text
items.tools.agent_toolset_20260401.configs.read.enabled
items.tools.agent_toolset_20260401.configs.read.permission_policy
items.tools.agent_toolset_20260401.configs.grep.enabled
items.tools.agent_toolset_20260401.configs.grep.permission_policy
items.tools.agent_toolset_20260401.configs.glob.enabled
items.tools.agent_toolset_20260401.configs.glob.permission_policy
```